# Planning inbound firewall rules when you run the self-hosted Claude Managed Agents server yourself

The Docker Compose stack and the server Helm chart handle one network restriction for you. An operator who starts the self-hosted Claude Managed Agents server another way, for example under a service manager, has to supply it. This worksheet covers inbound traffic.

| Possible source | Rule | Reason |
| --- | --- | --- |
| Your applications | Allow to the API port | They connect to the server. |
| Workers, which run the agent's shell and file tools | Allow to the API port | Workers connect to the server, and the server never connects to a worker. |
| Anthropic | None | Anthropic has no remote access to the server or its log. |
| Egress gateway, if you run it | Allow to port 8410, from the gateway only | See below. |

**API port.** All API requests arrive on one address and port. The default is `127.0.0.1:8400`, which other machines can't reach, so remote applications and workers need a different value in `server.addr`. Callers present a credential that you set or created, that your identity provider issued, or that the server generated, like the token a worker receives with each piece of work. None of these comes from Anthropic, and Anthropic holds none.

**Optional listeners.** Two more exist, one for Prometheus metrics and one for the egress gateway, and the server opens each only if you turn it on.

**Port 8410.** The egress gateway is an optional proxy between your sandboxes and the internet. The server listens for it on every interface and asks for the gateway's key. Traffic on this port is plain HTTP, and the server's answers carry stored credential values. Compose and Helm let only the gateway reach the port, and your own rules must do the same.